**Q: Is Claude's client-side fallback generally available, and which Python method am I supposed to call with it?**

It's still in beta. Client-side fallback is SDK middleware (code that runs around each request) that retries a refused request on the next model you list, and the calls it handles are those to the SDK's beta Messages methods. In Python, that means `client.beta.messages.create` for a regular call and `client.beta.messages.stream` for streaming:

```python
from anthropic import Anthropic, BetaRefusalFallbackMiddleware

client = Anthropic(
    middleware=[BetaRefusalFallbackMiddleware([{"model": "claude-opus-4-8"}])],
)

response = client.beta.messages.create(
    model="claude-opus-5-5",
    max_tokens=1024,
    messages=[{"role": "user", "content": "How do I prevent buffer overflows in C?"}],
)
```

Send the requests you want covered through the `beta` namespace, as shown here.